A developer maintaining a stroke dataset has two questions. Which extracted values can he rely on, and how much must he rebuild to add a new kind of test, one the tool does not yet include?

The clinical-note-extract skill in Anthropic's anthropics/healthcare repository (healthcare plugin) answers both. A field is trustworthy when `span_verified` holds, meaning its cited text appears verbatim in the note, and its check, if it has one, passed. A field with no check needs only the verified span. As for extending it, checks are dispatched on `check.kind` inside the validation step, so adding a check kind means adding a branch there. Nothing upstream changes. The workers that read the notes only return what they read and run no checks, which is why his new test stays confined to validation.